Two Claude API requests can have identical bodies and still present different tool sets to the preserved-thinking prefix check, the comparison that detects edits ahead of a replayed thinking block. This occurs when a beta causes the API to inject a tool on the server side; code execution and the web-search fallback are the cases. It is the single exception to the general rule that request headers lie outside the compared prefix.